**Best practices for co-browsing with the Zoom Cobrowse SDK**

In a co-browsing session, a support agent views the customer's browser and guides the customer with annotation tools such as a pen, a rectangle and a pointer. The customer support co-browsing guide in the partner-built Zoom plugin (GitHub repository anthropics/knowledge-work-plugins) sets out five best practices for such deployments: clear privacy disclosure, selective masking, session logging, agent training and customer consent.

Two of the five concern what the customer knows and controls. Under privacy disclosure, the guide recommends informing the customer of what the agent can see and displaying a banner that reads "Agent is viewing your screen". Under consent, it recommends obtaining explicit agreement before the session starts and allowing the customer to end the session at any time.

A third practice governs what the agent is shown. Masking hides sensitive customer data, and fields that carry the `.pii-mask` CSS class are masked. The guide's approach to selective masking treats hidden as the starting state: fields are masked by default and unmasked if needed. It also advises using the `.pii-mask` class liberally.

The remaining two apply to the support organization. Session logging has two parts with different purposes, since all sessions are tracked for compliance and agent actions are logged for quality assurance. Agent training likewise has two parts. Agents should be trained on the privacy controls, and the organization should establish best practices for how annotations are used.